**Anthropic.Bedrock 0.13.0: Organization API**

Anthropic.Bedrock 0.13.0 was published on 2026-08-26 as a release of the Anthropic C# SDK's Amazon Bedrock package. Its one listed feature was support for Organization API endpoints. It appeared a week after version 0.12.0 (2026-08-19) and was followed by version 0.14.0 (2026-10-14), which added native OpenTelemetry tracing.